The PostgreSQL server at a community theater's ticket office doesn't store its passwords as SCRAM. A volunteer setting up a rehearsal-scheduling agent wonders whether the example connection string applies to it.

Most of it does. For self-hosted Claude Managed Agents on Kubernetes, the server chart reads its connection settings from `database.url` in `cma-server-values.yaml`. A new install uses a file like this:

```yaml
earlierNames: false
release: 1.2.3
image:
  registry: us-docker.pkg.dev/my-project/cma
database:
  url: host=10.20.0.5 port=5432 user=cma_server dbname=cma_server sslmode=require require_auth=scram-sha-256
environments:
  - name: default
    namespace: cma
```

Because the theater's database doesn't use SCRAM, the volunteer leaves out `require_auth`. The database address, registry and release version also change to the theater's own. `earlierNames: false` is the setting for a new install, and the `environments` entry names the environment `default` with `cma` as its namespace.